After ten minutes of clicking around the chat window, a freelance wedding photographer named Dele still could not find where to pay for more than the free version of Claude.

The upgrade control for the Claude Pro plan lives in the account settings. Dele clicks his initials or name in the lower left corner of claude.ai and picks "Settings" from the menu that opens. He then goes to Settings > Billing, which is also reachable directly at claude.ai/settings/billing, and clicks the "Upgrade plan" button. That takes him to the upgrade page, where Pro is purchased. Pro is the paid plan for individual consumers and is available only to people physically located in one of Anthropic's supported locations.